New Claude Code users who want more than the two-minute setup instructions in a rollout message can take a course that costs nothing and lasts one hour. Admins who adapt the Slack/Teams launch post from the Claude Code communications kit will find it already linked among the learning resources. The address of the course is https://anthropic.skilljar.com/claude-code-in-action.